To make Zoom's root container fill the viewport and sit above an app shell in Client View of the Zoom Meeting SDK for web, this CSS can be applied:

```css
#zmmtg-root {
  position: fixed !important;
  top: 0 !important;
  left: 0 !important;
  right: 0 !important;
  bottom: 0 !important;
  width: 100vw !important;
  height: 100vh !important;
  z-index: 9999 !important;
}
```

It targets meetings that join while fixed headers, modals or a single-page app's layout hide the rendered Zoom UI. Client View is affected most, and Component View only occasionally, when its container is overlaid or mis-sized. The Zoom plugin's Meeting SDK troubleshooting guide calls this a "Black Screen" after join.